**Our pilot lives in one department and nobody else sees it. How does Anthropic's retail guide suggest spreading what we learn?**

Anthropic's Enterprise AI Transformation Guide for Retail advises designing pilots that reveal possibilities beyond their immediate scope. One of its examples is marketing seeing merchandising succeed with demand forecasting and then imagining campaign performance prediction. It also recommends structured cross-functional learning, such as a monthly "AI Showcase" where pilot teams highlight their projects. The guide says those sessions should include live demonstrations of AI in customer interactions or merchandising processes, and before-and-after comparisons of productivity or conversion metrics. They should also include open discussion of the brand consistency, customer privacy and quality control approaches discovered during implementation.